**Q: A colleague insists that hillclimbing with the Claude API skill only works on its own scaffold, so our two-year-old eval script has to be replaced. True?**

Your colleague is mistaken. The skill's `runner-scaffold.mjs` is the starting point for projects that have no runner. When a runner already exists, it stays.

There is one condition: before the hillclimb loop (`/claude-api hillclimb`) starts, check that your script has the same properties as the scaffold. Those are the `--variant` / `--model` / `--reps` / `--timeout-s` flags, rep-aware filenames with resume, frozen-pairwise-reference handling, read-only `_state.json`, jittered backoff, a per-case wall-clock ceiling, a served-model assertion, a harness-integrity gate and a failure sidecar. The check belongs before the first round, not partway through.